"Rank these six airlines by on-time rate this month, weighted by flights flown." A frequent-flyer community's bot gets requests like this and handles them poorly: the figures must be current, and the weighting is real arithmetic across several sources.

Questions that demand both up-to-date information and nontrivial computation over it suit the pairing of web search and code execution on Claude Platform. "Compare this quarter's earnings across the top five cloud providers" has the same shape.

```json
{
  "tools": [
    { "type": "web_search_20260209", "name": "web_search" },
    { "type": "code_execution_20260521", "name": "code_execution" }
  ]
}
```

Typically Claude searches first and then runs code on what it found. If that first pass reveals a gap, such as one airline's flight count being absent, it can optionally search again.